**Q: We have a few non-negotiables on our team, like never committing straight to main. How do we make Claude Code respect them for certain, and not only as a polite request?**

Enforce them with `PreToolUse` hooks. These are commands that Claude Code runs before a tool call, and they can block the call before it executes. Hooks always run, so they suit rules that must be guaranteed instead of suggested.

Typical hard rules include blocking commits to main, blocking writes to a production config directory, and blocking bash commands that contain `rm -rf`. The hook gets the tool name and input as JSON on stdin. To block, it must exit with code 2; other nonzero codes only show an error and let the action continue.